**Q: My team lead assumes Linked billing is a finished, stable product. Is it safe to treat the OAuth flow as fixed?**

That assumption is wrong. Linked billing, where customers pay for Claude usage in your product through their own Claude organization, relies on Claude Platform OAuth, and Claude Platform OAuth is a Beta Service. That means prerelease software, provided under your agreement with Anthropic (such as the Commercial Terms of Service) and the Service Specific Terms.

While the beta lasts, the endpoints you call, the parameters you pass, and the way they behave can all change. Anthropic also cautions that it might not be suitable for production use, so factor that into your launch plan.